Pro, Max, Ultra, Team, and Enterprise are the five plans whose users can add a remote MCP server to their claude.ai account as a connector from the Claude Code terminal. Two more conditions apply: the person must be signed in with claude.ai, and the setup must be an eligible one. The Dec 3, 2026 claude.com changelog gives these terms for the `--web` option of `claude mcp add`.